**Q: My understanding is that the optimization skill in Adspirer Social Ads recommends changes but only makes the ones I approve. Have I got that right?**

You have. The `adspirer-social-ads-optimization` skill is used for paid-social optimization recommendations and for user-approved changes. Within the Adspirer Social Ads plugin for Claude, its two jobs are finding wasted spend on Meta and TikTok and improving budget pacing through Adspirer. The approval step is consistent with a rule the plugin's listing states for the whole product, which is that every spend change needs the user's approval.